**Why a successful `edit` does not guarantee a lasting memory**

When a Claude Managed Agents session (beta) runs in a self-hosted sandbox, the agent never touches a memory store directly. It works on a local copy under `/mnt/memory/`, which the SDK's `EnvironmentWorker`, the process that executes tool calls on your infrastructure, reconciles with the store that Anthropic holds. Reconciliation happens after tool calls, at most once per sync interval. That interval is 15 seconds unless you change it, and 5 seconds is the lowest value allowed. A shorter interval means the local copy spends less time out of date, and the price is a higher number of memory-store requests.

Between two syncs, the two copies can diverge. A conflict arises when the agent modifies a file locally and the same file has also changed remotely since the last sync. The rule is fixed: the store wins. At the next sync the worker keeps the store's version, writes it over the local file and logs a warning.

The agent is not told. Its `write` or `edit` call returned success, and no error follows when the change is replaced. Recovery is simple once the loss is noticed: the agent reads the file again and applies its change to the new contents. For an operator, the evidence of a conflict is the warning in the worker's log.

This silence is the general pattern for memory in a self-hosted sandbox. Exactly one kind of memory error reaches the agent: the tool error that `write` or `edit` returns when it refuses a change under the directory of a store attached with `access: "read_only"`. A successful `edit` therefore shows that the local file changed, and nothing more.